The first request in a Claude Messages API tool loop has two jobs: it defines the tool and asks the question. This example uses four top-level fields, `model`, `max_tokens`, `tools` and `messages`, with the question sent in a `user` message.

```json
{
  "model": "claude-opus-5-6",
  "max_tokens": 4096,
  "tools": [
    {
      "name": "get_weather",
      "description": "Get the weather forecast for a city.",
      "input_schema": {
        "type": "object",
        "properties": { "city": { "type": "string" } },
        "required": ["city"]
      }
    }
  ],
  "messages": [{ "role": "user", "content": "What should I pack for Lands End today?" }]
}
```